Gustavo is building an admin dashboard in Rust, and one panel should show and change the data settings for a Google project tied to his organization. He has the project's display name handy and wonders whether the call needs that or something else.

The Anthropic Rust SDK provides Google project data controls in beta, at `client.beta().organization().providers().google().projects().data_controls()`. The project is identified by its `project_number`, so that is the value Gustavo needs. The resource has two methods on one path, `/v1/organizations/providers/google/projects/{project_number}/data_controls`. `retrieve(DataControlRetrieveParams)` reads it with GET, and `update(DataControlUpdateParams)` changes it with POST. Both return `BetaGoogleManagedProjectDataControls`, so the panel can render either result with the same code.

```rust
// params: DataControlRetrieveParams
client.beta().organization().providers().google().projects()
    .data_controls().retrieve(params).await
```